**Self-check: predict the behavior of a self-hosted sandbox worker**

Each item concerns Claude Managed Agents (beta) with a `self_hosted` environment, where an SDK `EnvironmentWorker` inside a per-session container handles one already-claimed work item and syncs attached memory stores.

**1. A reviewer flags this Python code for missing authentication. Is the reviewer right?**

```python
async with AsyncAnthropic() as client:
    task = asyncio.create_task(EnvironmentWorker(client, workdir="/workspace").handle_item())
```

No. The credential is left out on purpose, since the worker relies on the per-session work secret. `EnvironmentWorker` comes from `anthropic.lib.environments`, and its `handle_item()` method picks up the forwarded `ANTHROPIC_*` variables, including `ANTHROPIC_WORK_SECRET`, which is why the call has empty parentheses.

**2. What does the Go entrypoint pass to `HandleItem`?**

It passes a context created by `signal.NotifyContext(ctx, os.Interrupt, syscall.SIGTERM)` and an empty `environments.HandleItemOptions{}`. The receiver is `environments.NewEnvironmentWorker(client, environments.EnvironmentWorkerOptions{Workdir: "/workspace"})`.

**3. A store is attached with `access: "read_only"`. The agent tries `edit`, then changes the file through `bash`. What results?**

The `edit` call is refused with a tool error, as `write` would be; no other kind of memory error reaches the agent. The `bash` change goes through on local disk but is never synced, and the next remote change overwrites it. A write sent to the memory-store endpoints with the session's `secret` would be rejected as well.

**4. The session has stores attached, memory support is enabled, and the work item carries no `secret`. Does the agent run without memory?**

It does not. The work item fails.